**Getting an answer from a big table without pasting it into a Claude prompt**

A question such as the total of one column in a very large table needs a small result, yet pasting the table into a Claude API prompt makes all of it input. The cheaper route keeps the data out of context: mount it as a file and have the model do the calculation in a sandbox, so that just the result comes back. That route is the Files API paired with code execution. It has costs of its own, namely round-trip tokens and hourly container billing past a free allowance, so avoid it if the task involves no extraction or computation.